An engineering lead at a health plan sees that HIPAA is enabled for the company's Claude Enterprise organization. He wants his developers to debug a claims pipeline containing patient records with Claude Code, and his analysts to work on the same records in Cowork.

Enabling HIPAA alone brings neither Claude Code nor Cowork under the Business Associate Agreement (BAA). A second step is required: the Primary Owner must apply the HIPAA configuration to Claude Code (local mode), meaning the terminal and the Code tab of Claude Desktop, and to Cowork (local mode), meaning Cowork in Claude Desktop. This configuration is currently only available to organizations with an Anthropic account team. "Unified Claude Coverage for HIPAA customers" explains how to get it and how to prepare. Once applied, the Primary Owner can't remove it.